Patterns for web, iOS, Android, and AI agent frameworks come together with geospatial tools and style management in one plugin in the Claude marketplace on claude.com. Someone working on a location-aware app for iOS or Android, a web application, or a project on an AI agent framework will find that target named in its listing. That plugin is Mapbox, which is made by Mapbox.